The Northwind Media Network "Ad Creative Acceptance Policy", sample data in the content moderation example of Anthropic's claude-cookbooks repository, opens with a note on its own style: it is "Written the way a policy team actually writes: prose, for humans." The same note assigns the work of translation to the compiler, the step that converts policy text into rules. The compiler must turn each numbered clause into one or more machine-checkable rules over the extraction schema, and it must state explicitly when a clause can't be reduced to the available fields.